Custom Agent Skills, which encode an organization's own workflows and expertise for Claude, can be created in three ways: with the Skill Creator, through the API, or in Claude Code. Anthropic's on-demand Agent Skills webinar offers hands-on guidance for building them and includes best practices on three topics: scope, examples and composition.